Default rate limits govern the creation of dreams in Claude Managed Agents while the feature is in research preview. A dream is an asynchronous job that reads an existing memory store together with 1 to 100 past sessions and produces a new, reorganized store. Developers who need higher limits for creating these jobs should contact support at https://support.claude.com.